**What changed when Anthropic made 1M context generally available?**

Anthropic announced that the 1M-token context window, meaning the amount of text and other input a model can work with at once, had become generally available for two models: Claude Opus 4.6 and Claude Sonnet 4.6. Both models included the full window on the Claude Platform. The main pricing change was that standard rates applied across the whole 1M window, with no long-context premium. Anthropic summed this up as "One price, full context window." The same announcement also covered full rate limits at every context length, a higher media limit per request, and the end of the beta header requirement.